**Making a shutdown stick for the length of a restore**

A shutdown only helps if nothing reverses it. Restoring a self-hosted Claude Managed Agents database requires your workers to stay down until workspace retention is `0`, and your calling applications to stay down until an unpaused agent's session shows that it can run a command. A deployment tool can break that by undoing your changes and bringing stopped components back up. If Argo CD or something similar manages the deployment, switch off its automated sync first, and re-enable it only when all components run again and its source agrees with the deployment.